**API key billing in Claude Code**

An API key from Console, Bedrock, Vertex, or Microsoft Foundry puts Claude Code on pay-as-you-go billing. Usage is billed per token to the cloud account or Console account behind the key. There is no hard stop under this arrangement. Where a Claude Enterprise seat shows a limit message once its usage pool is spent, an API key session keeps going, and the account is charged for whatever it consumes.